A marketing lead, Tomas, has two complaints about Claude in his Slack channel: it can't open the team's Drive files, and its summaries are laid out the wrong way. He assumes one setting will fix both.

They are different problems, because four layers shape Claude Tag's behavior. Connectors are the systems Claude can reach and the credentials it uses for each. Plugins and skills teach it how to use a tool or follow a process. Custom instructions are standing guidance read in every session at a scope, meaning a channel, workspace, or organization. Channel memory holds facts Claude saves while working in a channel.

Connectors and plugins decide what Claude can do, so the Drive problem needs a connector. Instructions and memory shape how Claude does the work, so the layout belongs in custom instructions or channel memory.